**Q: We're on Claude Enterprise, and I'd like to control from a script how much extra usage each person can run up. Is there an API for that?**

Yes, the Claude Enterprise Admin API covers this with spend limits. A spend limit caps a member's usage credit spending over a recurring period. Through the API you can set those caps, see where each member's limit is inherited from, and review or act on members' requests for a higher limit.

The API is in public beta and is available only to organizations on Claude Enterprise plans that have usage credits enabled. If usage credits are off for your organization, ask your Primary Owner to enable them under Billing settings in Claude before you start.